Two engineers at an aquarium-supply store query the same automation identity and get different answers. His run is plainly denied, while hers says that the thing doesn't exist.

Both are missing the same access. For service accounts, workspace service accounts and federation resources, the Claude API answers the Anthropic Terraform provider according to the type of credential. An API key, which he used, gets a clear refusal. A federation profile or login that lacks the `org:admin` OAuth scope, which she used, gets "not found."

Holding the scope isn't always enough. A login with `org:admin` also gets "not found" when the person it belongs to is no longer an organization admin. So "not found" on these resources doesn't prove that anything was removed. She should check her credential's scope and her organization role before concluding that the service account is gone.